**Briefing: the Make plugin in the Claude marketplace**

Make appears as a plugin in the Claude marketplace on claude.com. Its listing carries the tagline "Build Make automations and AI Agents from Claude", and a user installs it by selecting the "Add to Claude" button on that listing.

*Purpose.* The listing describes the plugin as a way to deal with work that repeats. When a user notices recurring work while in Claude, the plugin turns it into a Make automation or AI Agent, and that automation or agent keeps running in the cloud.

*Where it is used.* Three Claude surfaces are named: Claude Chat, Cowork and Claude Code. From any of them, the listing says, a user can build, run and manage automations and AI Agents that are connected to the apps and data they need, without switching tools.

*Oversight.* Work started in Claude is not hidden from Make's own view. According to the listing, "Everything stays visible in Make's visual landscape, so you can inspect and change it anytime."

*Size of the tool set.* The plugin lists 24 tools, the named operations that it makes available in Claude. They act on five kinds of Make objects:

- scenarios
- connections
- data stores
- data store records
- teams

Each tool name starts with the kind of object and continues with the action, as in `scenarios_run` or `teams_get`.